Zero data retention (ZDR) is one of the organization and workspace settings that block Claude API requests coming from a browser. A blocked request receives a 401 error. The block stays in force even when the Anthropic TypeScript SDK client has browser support enabled:

```typescript
const client = new Anthropic({ dangerouslyAllowBrowser: true });
```

That option only lifts the SDK's own default, which disables use in web browsers. It has no power over the settings of the organization or workspace. ZDR is given as one example of such a setting, so others can produce the same 401 result.